**Step 6 of vendor-agreement-review: the work-product header**

Step 6 of the commercial-legal plugin's `vendor-agreement-review` skill, in Anthropic's claude-for-legal repository, is where Claude assembles the review memo. The step begins by having Claude prepend the work-product header, which it takes from `## Outputs` in this file:

```
~/.claude/plugins/config/claude-for-legal/commercial-legal/CLAUDE.md
```

The header is not the same for everyone. It differs by user role, and the role is recorded in the same file under `## Who's using this`.